**Where do I get the official checker for the Access Transparency log? A teammate mentioned a command-line tool but couldn't recall what it's called.**

Your teammate means `axt-verify`, Anthropic's open-source verifier for the Access Transparency transparency log. Its repository is https://github.com/anthropics/axt-verify.

The tool reads your key from `ANTHROPIC_COMPLIANCE_ACCESS_KEY`. The log is served through the Compliance API, using the same key and scope as the Activity Feed. Keep the tool current: a release that does not rebuild the newest leaf version (the byte that says which fields a log entry commits to) reports a failure for every event with that version. The log itself is in beta and is part of Access Transparency, which is available to eligible customers.